**Behavior changes that raise no error in a Claude Opus 5.6 migration**

Migration changes for Claude Opus 5.6 on the Messages API come in two kinds. Some make a request fail with a 400 error. Others let every request succeed yet still alter what the application does. The second group includes the default effort level, the moment thinking summaries arrive, compaction (beta), warnings before context editing (beta) clears tool results, responses without a `text` block, tokenization and image limits. Which of these apply depends partly on the model you are leaving, and none of them announces itself through an error.